# Worked example: reading a zero-tools error in Claude Code

A developer defines a Claude Code subagent named `code-reviewer` with a single entry in its `tools` list. The launch fails:

```text
Agent 'code-reviewer' would be spawned with zero tools — refusing. Its tools list resolved to nothing: unrecognized [Grpe]. Fix the agent's tools frontmatter or pass a different subagent_type.
```

Claude Code prints this when no entry in the list matches a usable tool. It declines to launch the subagent, which would be unable to act.

**Step 1: read the group.** The message files each failed entry under one of three causes. "Unrecognized" means the entry matches no tool name, most often through a typo. "Not available to subagents" marks a real tool that subagents can't use. "Matched no tools in this session" marks a valid entry with nothing to match right now, such as `mcp__github__*` without a connected GitHub MCP server, or `Agent` at the depth limit. Here `Grpe` is unrecognized, and changing it to `Grep` in the frontmatter solves the problem. Passing a different `subagent_type` is the other option that the message names.

**Step 2: add MCP tools correctly.** The developer now wants the subagent to use a connected MCP server, one of whose tools is called `mcp__reports__v2__get_totals`. Going by that tool name, the server's name is `reports__v2`. The entry is built from `mcp__`, the complete name and `__*`:

```text
mcp__reports__v2__*
```

Shortening it to `mcp__reports` would refer to a server called `reports`, and the subagent would get none of the `reports__v2` tools.